**Requests stop after a server move**

Over the weekend, Kwame's team at a university library moved their document tool to a new subnet. On Monday Claude can't reach it, and the logs show "IP validation failed".

The message comes from the MCP Gateway, the Anthropic-provided part of MCP Tunnels (private beta), which connects Claude to MCP servers in a private network. The gateway validates upstream IPs to help prevent server-side request forgery (SSRF). This error means that the upstream server resolved to an IP outside `allowed_ips`, the CIDR ranges that the gateway may connect to.

Kwame checks what the hostname resolves to:

```shell
dig +short docs-mcp.internal
```

If the IP is legitimate, he updates `allowed_ips` in the gateway config to include the correct CIDR range, keeping it to the smallest range that covers his MCP servers. The setting has this shape:

```yaml
upstream:
  allowed_ips:
    - 10.0.0.0/8
```